An empty `content` list in a `web_search_tool_result` block means that the Claude API's web search tool ran the query successfully and matched nothing. It is not an error. Failures look different: `content` becomes a single `web_search_tool_result_error` object with an `error_code`, whereas a zero-result search keeps the list form and has no items in it.

```json
{
  "type": "web_search_tool_result",
  "tool_use_id": "srvtoolu_a93jad",
  "content": []
}
```